**Q: I'm about to go through the Claude Cookbook's latency optimization notebook. I assume it just switches on every speed trick together and shows a before-and-after time?**

That isn't how it works. The Claude Cookbook notebook "latency optimization on the Claude API" builds a latency eval for a sample agent and then applies latency-reduction techniques to that agent individually, a single technique per step. Speed is also not the only thing it looks at: it checks that the quality of the agent's output remains above a threshold. The notebook therefore covers two questions, how long the agent takes to respond and whether its answers are still good enough. You can run it from https://platform.claude.com/cookbook/latency-optimization-latency-optimization.